The Email Campaigns & Newsletters - Poptin plugin, listed in the Claude marketplace, includes three components. One is a connector named Poptin Email Campaigns, which connects to `mcp.popt.in`. The other two are skills: `analyze-poptin-email-campaigns`, for reviewing campaign performance and inspecting saved segments, and `manage-poptin-email-campaigns`, for creating, editing, sending, scheduling, pausing, resuming or deleting campaigns.